Sofia's services call Claude on Google Cloud's Agent Platform through several regional endpoints in the United States and Europe. She has started a spreadsheet with one encryption key per location and expects a long list.

The list is shorter than she thinks. The Claude API's beta Google-managed data controls assign keys and buckets per region, and the Google endpoint that receives a request determines its region. The code `us` covers the US multi-region endpoint plus the regional endpoint of each location whose name begins with `us-`. The code `eu` covers the EU multi-region endpoint plus the regional endpoint of each location whose name begins with `europe-`.

For those endpoints, Sofia needs two entries, `us` and `eu`. She uses them as map keys in `external_key_ids` or `buckets` when posting to `/v1/user_profiles/{user_profile_id}/providers/google/data_controls`.